Gamma can be put into workflows in two ways, according to its Claude Marketplace listing. The Gamma API generates content programmatically. The Gamma connector lets a user create directly from Claude. The listing describes the result as being able to research, analyze and design without switching tools.